# Post-incident review: a spend dashboard that undercounted after a migration

**Background.** A Claude Console organization moved its dashboard from the legacy `/v1/organizations/usage_report/messages` endpoint to `GET /v1/organizations/analytics/usage`, part of the beta Usage and Cost Analytics API, using raw HTTP calls.

**What needed no work.** The Admin API key, the `anthropic-version` header, `starting_at`, `ending_at`, the `[]` suffix on array parameters, the pagination field names, the token and cost field names, and the `1m`, `1h` and `1d` usage bucket widths all carried over. The team correctly added `anthropic-beta: analytics-usage-cost-2026-08-24` to every request.

**Cause 1: only the first page was read.** Legacy `limit` counted time buckets. The new `limit` counts rows per page, from 1 to 1,000 with a default of 20, so the page count depends on how many combinations have data.

**Cause 2: the parser assumed buckets.** Legacy `data` listed time buckets oldest first, empty ones included, each with a `results` list. The new `data` is a flat list of rows ranked by `order_by`. Every row has its own `starting_at` and `ending_at`, keeps dimensions under `group` and metrics under `usage` (or `cost`), and exists only when the combination had activity.

**Cause 3: a typo went unnoticed.** One workspace ID was wrong. The legacy API answered unknown workspace or API key IDs with an error; the new one matches nothing. A misspelled `models[]` name behaves the same way. Each list accepts up to 100 values.

**Follow-up renames.** `account_ids[]` and `service_account_ids[]` merge into `actor_ids[]`, which takes the same tagged IDs. Grouping by `account_id` or `service_account_id` becomes `group_by[]=actor` or `actor_type`, and the IDs are read from `actor.user_id` or `actor.service_account_id`. The filter `context_window[]` is now `context_windows[]`.